The Webex Suite MCP, which appears in the Claude marketplace as Webex for Claude, includes support for Vidcast video content. From Claude, a user can browse their own videos, find videos shared with them, search across org-wide Vidcasts, and get transcripts or highlights from any video. The listing includes the sample prompt "Find Vidcast videos about the new product onboarding."